How trust levels get divided in Claude Managed Agents (beta) depends on how far access extends. Where a credential can be confined to one workspace, separate workspaces do the job. The preferred confinement is a Workload Identity Federation rule enabled only there, with a workspace-scoped API key as the fallback. On Claude Models on Google Cloud (Anthropic managed), Google Cloud IAM controls access and a role covers every workspace in its project. A design carried over to that platform should therefore draw its dividing line between Google Cloud projects.